**Subagent threads and non-budget stops**

Subagent threads follow their own rule for stops in Claude Managed Agents (beta) sessions with async tools. After any stop except the budget, the next message to the thread ends its scripts. Three conditions limit this. The message has to come before the thread goes idle, scripts that wait only on you stay open, and the rule doesn't cover an error that comes as a thread starts to run again. Following such a stop, scripts that the server paused because of unread output are ended by the server as well.